"Lay the foundation" is Step 1 of Anthropic's Enterprise AI Transformation Guide. It holds that driving AI transformation across a whole enterprise starts with organizational groundwork, which enables sustainable adoption and measurable impact. The step covers how to define an AI strategy, how to drive alignment, and how to establish a clear AI governance framework. Anthropic says these practices were gleaned from its own experience working with leaders who were charting their organizations' AI journeys.